**I sent a Compliance API project delete and got a 503 with no error code in the body. Can I assume nothing was deleted?**

You can't, if the project is in the new projects experience. On project and file deletes for that experience, a 503 without an `error.details.error_code` leaves the outcome unknown: the delete might have run in part or in full.

Handle it as you would a timeout, and retry the request without assuming everything is still in place. This applies to `DELETE /v1/compliance/apps/projects/{project_id}` and to `DELETE /v1/compliance/apps/chats/files/{claude_file_id}`. A 503 with the code `organization_data_location_unknown`, or with `deletion_not_run` and `x-should-retry: false`, is a separate case and an exception to the usual transient-retry rule.